Step two of Claude API user profile setup is a check: confirm that your end customers' requests carry a user profile ID. It follows step one, in which you create a user profile for each end customer (a customer who uses Claude through your product or platform) and send that profile's ID on every request you make for them. The user profile ID is the opaque identifier that Anthropic assigns when a profile is created.